Some findings a contracts manager can handle alone, and others belong with her boss. She wants a review tool to tell her which is which. The Regulatory Counsel plugin in Anthropic's claude-for-legal repository learns this through one plain-English question in `/regulatory-legal:cold-start-interview`.

The skill asks who a matter goes to when a review finds something that needs someone more senior to sign off. It gives four examples: a policy gap that needs a company decision, a comment letter that takes a position on behalf of the company, a material regulatory change that rewrites practice, or a decision above the user's authority.

She can reply with a name or a role, such as the GC, the CCO or her boss, or say "I decide myself." That answer is how the plugin knows when to say "you can handle this" versus "loop in [X]."